**How to add thinking to a tool loop on the Claude Messages API, in three stages**

A tool loop is the part of an application that sends a request to Claude, handles the tool call that comes back, and sends a further request. Thinking is the reasoning that Claude produces along the way, and an application finds it in thinking blocks. The following order adds one concern at a time.

1. **Learn the traffic for a single call.** Anthropic's example "Reading the requests of a Messages API tool loop" takes one tool call and shows that two requests and two responses sit behind it. It goes through them field by field, which makes it a useful reference to hold against your own logged requests.

2. **Bring in adaptive thinking.** Adaptive thinking can be used with a single tool call or with several. Once the two are combined, your loop has an extra duty: the thinking blocks have to be passed back correctly. The cookbook guide "Use thinking with tools" covers both the combination and the handling of those blocks. Get the one-call case right first, then try a task that needs several calls.

3. **Extend the loop into an agent.** An agent that uses thinking can reason in the gaps between its tool calls, and it can carry that reasoning from one turn of the conversation into the next. Anthropic demonstrates this in "Build an agent that thinks across tool calls", where the project is a small inventory agent.

After each stage, reread the requests that your code sends. At stage one, count them per tool call, and from stage two onward, check how the thinking blocks are being returned.